# Decision Guide: Where Should an MCP Authorization Idea Go?

Someone with an idea for authorization in the Model Context Protocol (MCP) should pitch the problem to the Authorization Interest Group (Auth IG) before investing in a SEP, the kind of proposal that passes through MCP's SEP process. Every pitch faces the same two questions.

**Is the problem worth solving?** The group looks for real demand from deployments. It also asks whether the gap lies in the protocol or merely in a single product.

**Does it belong here?** Four homes are weighed:

- the core MCP specification
- an official extension in ext-auth
- an unofficial extension
- an upstream standards body

The name ext-auth refers to `modelcontextprotocol/ext-auth`, the GitHub repository that the Auth IG stewards. Authorization extension specifications land there through pull requests.

**If both answers are yes,** write a SEP or an ext-auth pull request under the normal SEP process, and obtain sponsorship in the way the SEP guidelines lay out. Then come back to the Auth IG Call with progress updates and demos while the draft matures.

**If the topic seems to need its own group,** expect the default to be no. The Auth IG charters no sub-group, channel or meeting series for individual topics. People who already hold separate meetings on a subject may carry on, and they report outcomes through agenda slots on the call.

**If a deliverable genuinely needs its own decision rights,** a separate Working Group can be proposed through the standard process. That route is an exception and not the usual path.